**`injection_location` and `networking` on vault credentials**

`injection_location` and `networking` are two settings on each environment variable credential in Claude Managed Agents (beta), where credentials should be kept in vaults. For `injection_location`, the recommendation is request headers only. For `networking`, it is `limited`, with only the hosts the key is for. Java and PHP spell the first setting `injectionLocation`. C# and Go use `InjectionLocation` and `Networking`. Environment variable credentials are not available with self-hosted sandboxes.